A museum educator wants visitors to ask a question out loud at an exhibit and hear a spoken answer that does not sound robotic. She needs one service to turn speech into text and text back into speech.

The ElevenLabs cookbook in Anthropic's claude-cookbooks GitHub repository describes ElevenLabs as a provider of exactly these two things. According to the cookbook, ElevenLabs offers AI-powered speech-to-text and text-to-speech APIs for creating natural-sounding voice applications. It also names two advanced features: voice cloning and streaming synthesis. For her exhibit, the speech-to-text API would transcribe the visitor's question and the text-to-speech API would voice the reply. The cookbook pairs this speech processing with Claude's responses to build a low-latency voice assistant, so it is a working example of the combination she has in mind.